Real-time brand, market and competitor intelligence is what one Claude marketplace listing says Claude can supply once its app is in use. The listing ties that intelligence to the user's own Brand24 projects, which power it. The app making the claim is Brand24, a social listening app for Claude with the tagline "Analyze online discussions".